To renew library books for patrons through the library's website, a developer has started provisioning a whole virtual desktop just so Claude can see a browser window and click on it. Nothing in the task ever leaves the webpage.

Claude Platform has two tools that could apply, and the browser use tool is the closer fit for work that stays inside webpages. Its member tools read and act on the page itself, and it doesn't need a full desktop environment, so the virtual desktop can be dropped from the plan.

The computer use tool (`computer_toolset_20260801`) serves a different need: it gives Claude screenshots along with mouse and keyboard control of a desktop. It becomes the relevant choice if the renewal flow later extends beyond webpages, for instance into a circulation program installed on the librarian's computer.